**A Zoom plugin skill marked `user-invocable: false`**

The setting below appears as the last of three fields, after `name` and `description`, in the SKILL.md frontmatter (the file's opening metadata block) of a skill for debugging broken Zoom implementations:

```yaml
user-invocable: false
```

That skill belongs to the partner-built Zoom plugin for Claude in the anthropics/knowledge-work-plugins repository on GitHub, and the `name` field in the same block identifies it as debug-zoom-integration.